After moving from Opus 4.7 to a later model in her terminal, Chidinma notices that Claude Code no longer shows a running checklist during long jobs. She considers asking Claude to keep a to-do file in her repository, worried that it will lose its place.

The missing list is by design. On models later than Opus 4.7, Sonnet 4.6, and Haiku 4.5, Claude Code leaves the task-tracking tools (`TaskCreate`, `TaskGet`, `TaskUpdate`, `TaskList`, and `TodoWrite`) off by default. Claude on those later models keeps track of multi-step work without a written checklist, and the tools' definitions and reminders take up context. Background sessions and cloud sessions are the exception, with the tools provided on any model.

If Chidinma wants the visible list back, she can start with `claude --allowedTools TaskCreate`.